**One effort level for tricky cases, another for bulk work**

A freight forwarder runs Claude Opus 4.7 against a customs declaration program in two modes: a few unusual shipments during the day, and thousands of routine status lookups overnight. The developer has been guessing how much work to let the model spend on each.

Claude Opus 4.7 operates desktops only through `computer_20251124`, the computer use tool version that requires a beta header on the Claude API. For that pairing, Anthropic's internal benchmarking suggests two values for the `effort` setting. `high` is the suggested default, which suits the daytime shipments. `low` is suggested for workloads with high throughput or tight costs, which describes the overnight lookups.

These suggestions are specific to Claude Opus 4.7 with `computer_20251124`. For Claude Sonnet 4.6 and Claude Opus 4.6 on the same tool, the suggested default is `medium`.